**Q: What does the CodeRabbit plugin for Claude Code cost, and is there anything I need in place before trying it on my repo?**

The plugin is free to use, according to its listing in the Claude marketplace, and it works within any Git repository. One prerequisite applies: you have to install the CodeRabbit CLI, CodeRabbit's command-line tool, and authenticate it before you use the plugin. Installing the CLI is not enough without the authentication step. With both steps done, you can run `/coderabbit:review` in Claude Code to review the code changes in your Git repository.